**Q: I'm new to this. When an app built on Emergent breaks or looks wrong, does a person have to step in and fix it?**

Anthropic's case study on Emergent describes debugging there as autonomous. Claude analyzes stack traces (the error reports that show where a program failed), identifies root causes and implements fixes without human intervention. For the interface, Claude uses its vision capabilities to verify UI functionality through visual testing. It also makes architecture decisions on Emergent's platform, selecting appropriate tech stacks and implementing design patterns. These descriptions apply to Emergent's deployment, and the case study does not specify the Claude version.